**If I use the Poptin plugin to write a promo email in Claude, it just sends the thing on its own once the draft is done, right? That makes me a bit nervous.**

No, you approve it. According to its Claude marketplace listing, the "Email Marketing & Pop Ups - Poptin" plugin has the user approve each send or schedule. The listing describes several steps that come with campaign work: you can draft newsletters or promotional emails, choose an email template, and preview exactly who can receive each campaign. For your promo, that means you can write the message in Claude, pick the template, and look at the possible recipients. Whether the email goes out immediately or is scheduled for later, it needs your approval.